Settings > Apps > Claude > Permissions is where an Android user manages the app permissions of Claude for Android, at any time. Permissions appear under **Allowed** and **Not allowed**, and opening one lets the user change it. "Allow only while using the app" and "Ask every time" adjust Claude's access, while "Don't allow" removes the permission. Health Connect permissions are handled separately from this screen.